**The tunnel creation sequence in the Claude Console**

Tunnel creation for MCP tunnels (research preview on Claude Platform) follows this order:

1. Open `platform.claude.com/workspaces/default/resources/mcp-tunnels` and select the workspace.
2. Click **New tunnel** and enter a name, which is required.
3. Turn on **Set up programmatic access** if you want it.
4. Click **Create tunnel** to provision the tunnel and open its detail page.

No connectivity exists yet. It is established once the tunnel stack in your network dials in with the tunnel token and a CA certificate is registered.